News briefs about the world, country risk and armed conflict make up half of the subject areas offered by one plugin in the Claude marketplace; maritime chokepoints, natural hazards and market snapshots make up the other half. The plugin with this coverage is called World Monitor. Its listing states that the information in each of these areas reaches Claude from the World Monitor MCP server.